To keep its traffic on American infrastructure without depending on one location, a lawn-care quoting tool alternates between several US regions in its own code. Its developer is adopting Claude Sonnet 5.6 and would like to delete the rotation logic.

Claude Models on Google Cloud (Google managed) has a multi-region endpoint type for this. Requests go to any region inside one broad geography, which gives higher availability than a single region. The region value `"us"` covers the United States through `aiplatform.us.rep.googleapis.com`, and `"eu"` covers the European Union through `aiplatform.eu.rep.googleapis.com`. With the Python SDK:

```python
from anthropic import AnthropicVertex

project_id = "MY_PROJECT_ID"
client = AnthropicVertex(project_id=project_id, region="us")
```

The budget needs a small adjustment: on Claude 4.5 and later models, which include Claude Sonnet 5.6, a multi-region endpoint costs 10 percent more than the global endpoint.